To report an overload that arrives while streaming text from the Claude API in Python, put the whole streaming loop inside `try`. The status of an in-stream error is 200 or missing, so the handler branches on the error type and uses `raise` for types that it doesn't handle:

```python
client = anthropic.Anthropic()

try:
    with client.messages.stream(
        model="claude-opus-5-6",
        max_tokens=1024,
        messages=[{"role": "user", "content": "Hello, Claude"}],
    ) as stream:
        for text in stream.text_stream:
            print(text, end="", flush=True)
except anthropic.APIStatusError as e:
    if e.type == "overloaded_error":
        # One error.type: overloaded_error
        print("\nOverloaded:", e.api_message)
    else:
        raise
```

In the latest Python SDK, the class to catch is `anthropic.APIStatusError`.